**Q: A balance in TRES Finance doesn't match. Which report do I check?**

It depends on which two figures disagree. The `tres-report-advisor` skill from the TRES Finance plugin for Claude Code picks by type of mismatch:

- For UI vs. report, use Asset Balances (`RAW_BALANCES`), the source of truth for current balances.
- For on-chain vs. book, use Ledger Reconciliation, specifically its Historical Token/Fiat Reconciliation tabs.
- For current vs. previous, use Balance Trends (`BALANCE_TRENDS`) and check the Previous Amount/Fiat columns.
- For cost basis vs. quantity, use Cost Basis Stack Per Wallet to see individual lots.

On that last case, the skill notes that the cost basis stack may differ from the current balance.